Several consultants at a design agency want to tailor Claude to their own work and pass what they build to colleagues. Helen, the Owner of the agency's Claude Enterprise organization, is unsure whether everyone should be free to do that or only a few people. She is looking at Governance, the third of the five decisions in a Claude Enterprise rollout. Governance settles who can build and share customizations, and how freely. Its answer depends on what access already reaches, meaning the surfaces (the places members use Claude) and connectors that each group was given in the Access decision. Helen should confirm what each group can reach, and then decide who may build customizations, who may share them, and with how much freedom.